Before starting Claude Code on a pull request or merge request with `--worktree`, take care of anything that would prompt you. Put your SSH key in `ssh-agent`, whose keys remain usable, and do one manual `git fetch` so a new host gets recorded. Claude Code won't pause for a password, a key passphrase or a new-SSH-host confirmation from git or ssh. In those situations the fetch fails and Claude Code exits, printing `Error creating worktree: Failed to fetch PR/MR #<number>`.